# Checklist before the first start of the self-hosted Agent Proxy

Go through these items before running `claude self-hosted-agent-proxy run`, the Claude Code command that starts the self-hosted Agent Proxy.

1. **Agent Proxy key.** Is the key file present, and readable only by the proxy's account? A missing key, like a mistyped `run` command, exits with status 78, which marks a refusal that restarting can't cure.
2. **Interception CA.** Does one PEM file contain both the certificate authority's certificate and its RSA private key, unencrypted and at least 2048 bits long? Confirm that the certificate has `basicConstraints=critical,CA:TRUE`, allows certificate signing, and includes a subject key identifier. A CA file that the proxy can't load gives status 1, the catch-all that also covers a failed download.
3. **Listener certificate and key.** Unless the listener is on a loopback IP address or behind a TLS terminator, prepare both as PEM files. The certificate allows `serverAuth`, names each address that runners use in a `DNS:` or `IP:` subject alternative name, and is signed by the serving CA. That CA has `basicConstraints=critical,CA:TRUE` and may sign certificates.
4. **Read access.** Can the proxy's account open all files named in the settings and all `file:` paths in the optional secrets file?

During the download, Claude Code prints the license and beta notices, which go to the log if the proxy runs as a service. Afterwards, look for `LICENSE.txt` and `THIRD_PARTY_NOTICES.txt` next to the proxy in `claude-agent-proxy/versions/<version>/`. With the default `$XDG_DATA_HOME`, the folder is under `~/.local/share` of the proxy's account.